A chief of staff at a financial group oversees several business lines: deal advisory, a research desk, a buyout fund and a client advisory arm. He wants to know whether Anthropic has built anything tailored to each, and where his teams would find it.

Anthropic developed five finance plugins for Cowork: financial analysis, investment banking, equity research, private equity and wealth management. Anthropic says each plugin brings the domain expertise, expected output quality and workflow patterns relevant to how that function actually operates. His four business lines map onto investment banking, equity research, private equity and wealth management, while financial analysis covers baseline workflows that all finance analysts need. When it announced them, Anthropic said all five were available in its public finance plugin repository, where teams can install them directly.